**Briefing: keeping a Zoom webhook endpoint enabled**

A webhook endpoint is the URL to which Zoom posts event notifications. The partner-built Zoom plugin in anthropics/knowledge-work-plugins includes an Express.js webhook server example in its rest-api skill. According to that example, Zoom revalidates each endpoint every 72 hours, and consecutive revalidation failures escalate in three steps:

- After 2 failures, Zoom sends a first email notification.
- After 4 failures, Zoom sends a second email notification.
- After 6 failures, Zoom disables the webhook.

To help ensure uptime, the example adds a `GET /health` route. It calls `checkDependencies()`, a placeholder meant to check the database connection, external APIs and similar dependencies. A healthy server answers 200 with `status: 'ok'`, a timestamp and its uptime, and an unhealthy one answers 503.

```javascript
app.get('/health', (req, res) => {
  const isHealthy = checkDependencies();

  if (isHealthy) {
    res.status(200).json({
      status: 'ok',
      timestamp: new Date().toISOString(),
      uptime: process.uptime()
    });
  } else {
    res.status(503).json({
      status: 'unhealthy',
      timestamp: new Date().toISOString()
    });
  }
});

function checkDependencies() {
  // Check database connection, external APIs, etc.
  return true;
}
```

Configuration is checked at startup. A `.env` file holds `ZOOM_WEBHOOK_SECRET`, `PORT=3000` and `NODE_ENV=production`. The server loads these with `require('dotenv').config()` and throws an error if `ZOOM_WEBHOOK_SECRET` is absent.

The example also names five requirements for the deployed endpoint. It must use HTTPS, because Zoom sends only to HTTPS endpoints. Its URL must be publicly accessible. It needs TLS 1.2+ with a valid certificate from a Certificate Authority, and a fully qualified domain name rather than an IP address. It must respond within 3 seconds.